# Improving cache hit rates in a Claude batch

Consider a batch in which every Claude request asks a different question about the same long document. The shared context makes prompt caching relevant, but processing in the Message Batches API can run past 5 minutes. For better cache hit rates on batches with shared context like this, a developer should consider the 1-hour cache duration.